Cutover night is scheduled for a travel-itinerary builder, and the release manager wants a go or no-go signal before qualifying corporate clients are switched over. Part of the product runs on Microsoft Foundry and part on Claude Platform on AWS.

Before moving eligible end-customer traffic, the company has to confirm that zero data retention (ZDR) access is on, and who confirms it depends on the platform.

- **Amazon Bedrock, Claude Models on Google Cloud (Google managed), and Microsoft Foundry:** the Anthropic account team confirms that access is on.
- **The other platforms (the Claude API, Claude Platform on AWS, and Claude Models on Google Cloud (Anthropic managed)):** the company confirms the retention settings and sends a test request.

For the Foundry portion, the manager waits for word from the account team. For Claude Platform on AWS, an organization admin checks the retention settings, and a developer sends a request through the eligible workspace to a model that the terms cover.